**"Change instructions mid-conversation and keep your cache"**

"Change instructions mid-conversation and keep your cache" is an entry in Anthropic's changelog that describes mid-conversation system messages, which are `role: "system"` messages sent after a user turn on Claude Opus 4.8. The entry starts from the observation that instructions sometimes change partway through a long session. According to Anthropic, sending the new instructions this way preserves prompt cache hits, so an agent receives them without paying to reprocess the conversation.